After a server runs a tool for Claude on Amazon Bedrock, it reports back three things: which request is being answered, what the tool returned, and whether it worked. The first is covered by reusing the tool use ID from Claude's request, the second by including the tool's real output, and the third by a status marking success or error. These three pieces are bundled into a tool result part, named `toolResult`, which travels to Claude inside a user message.